**Auto mode and package-running allow rules in Claude Code 2.1.327**

Auto mode, a Claude Code permission mode with its own safety check, was changed in version 2.1.327 (November 17, 2026) to ignore more allow rules that run any package. It also began ignoring path or version forms of rules it already ignored. For commands under those rules, the safety check made the decision. Two examples of ignored rules:

```
Bash(pnpm dlx *)
/usr/bin/npm run:*
```